`tls handshake failed` in the Claude Enterprise MCP tunnel proxy log has two readings. One line during a reconnect is expected. A line for each request means that Anthropic rejects the proxy's certificate. In the repeating case, check four causes: the certificate authority (CA) isn't active on the tunnel, the route name has an underscore, the server certificate expired, or your own certificate misses a requirement.